**Names of the cost and usage endpoints in the Claude Enterprise Analytics API?**

There are four, all in public beta as of May 7, 2026:

```
user_usage_report
user_cost_report
usage_report
cost_report
```

The names come in two pairs. Two of them begin with `user_`, and two have no prefix. Within each pair, one name contains "usage" and the other contains "cost". Together, these four endpoints are how the Claude Enterprise Analytics API returns token usage and USD cost. Anthropic released them for Claude Enterprise organizations on consumption plans.